`diagnostics.previous_message_id` takes one of two kinds of value in a Claude API request that uses cache diagnostics, the feature for locating the cause of prompt cache misses. On the first turn it is `null`, which opts in when no prior message exists to compare against:

```json
"diagnostics": {"previous_message_id": null}
```

On every turn after that, it holds the `id` returned by the previous response.